**Showing and clearing a loading skeleton in an MCP widget**

While Claude is still streaming the arguments of a tool call, an MCP app widget has no result yet but can display a skeleton placeholder, for instance "Preparing: <title>…". If the call gets aborted, that placeholder has to be removed. The messaging reference in Anthropic's `build-mcp-app` skill (`mcp-server-dev` plugin) assigns each step a handler from `@modelcontextprotocol/ext-apps`: the skeleton goes up in `app.ontoolinputpartial` and comes down in `app.ontoolcancelled`.

```js
app.ontoolinputpartial = ({ arguments }) => {...}
app.ontoolcancelled = () => {...}
```